**Rolling an organization-owned Plugin back to an earlier version**

Serving members an earlier stored version of an organization-owned Plugin, or any other stored version, has a lasting side effect on the Claude platform: the chosen version becomes pinned. Versions uploaded afterward through the API are kept in storage without replacing the one being served, and neither the API nor claude.ai currently offers a way to unpin. The request that does this is `POST /v1/organizations/plugins/{plugin_id}`, known as Update Plugin in the beta organization Plugins API.